**Q: We added RAG to our Claude app, but the answers are still weak. I thought RAG guaranteed better accuracy?**

It offers no such guarantee. Retrieval augmented generation (RAG) fetches information from an external knowledge base at runtime and passes it to the model with the query, so its effectiveness depends on the quality and relevance of two things. The first is the knowledge base itself. The second is the knowledge that actually gets retrieved for a given query.

Check them separately. Look at whether the knowledge base holds good material relevant to your users' questions, then inspect what was retrieved for a weak answer. A strong knowledge base helps little if the retrieved passages don't relate to the query.